**First week with the Anthropic Python SDK. Could someone show a whole request where Claude hits my SQL tool from a script it writes?**

That pattern is programmatic tool calling. The `tools` list carries two entries: the code execution tool (`code_execution_20260120` or later) and your custom tool, whose `allowed_callers` field makes it callable from code.

```python
client = anthropic.Anthropic()

response = client.messages.create(
    model="claude-opus-5-6",
    max_tokens=4096,
    messages=[
        {"role": "user", "content": "Which region had the highest revenue: West, East, or Central?"}
    ],
    tools=[
        {"type": "code_execution_20260120", "name": "code_execution"},
        {
            "name": "query_database",
            "description": "Execute a SQL query against the sales database. Returns a list of rows as JSON objects.",
            "input_schema": {
                "type": "object",
                "properties": {
                    "sql": {"type": "string", "description": "SQL query to execute"}
                },
                "required": ["sql"],
            },
            "allowed_callers": ["code_execution_20260120"],
        },
    ],
)
```

When the script calls `query_database`, the response stops with `stop_reason: "tool_use"`, and you return the result so the code can complete.